**Worked example: a first billed request with Linked billing**

Priya's team builds a contract-drafting app on the Claude API and wants customers' own Claude organizations to pay for their usage. That arrangement is Linked billing, part of the Claude Platform OAuth beta, where endpoints, parameters, and behavior can still change. Anthropic's procedure for linking a customer and billing requests to them begins with a test customer, so Priya links one of those first.

**Approval.** Signed in with the Admin role in the organization being linked (Billing would also work), the tester goes through the screens on `auth.claude.com`. At **Set a monthly spend limit**, they enter the app's spend cap, the most it should bill them each month, in whole US dollars.

**Code exchange.** Priya's back end exchanges the code after the approval. This is the event that triggers Anthropic's linking email. An approval with no exchange sends none, and delivery is never guaranteed.

**Beta header.** Her requests that send `billing_policy` carry the beta header `user-profiles-billing-2026-10-01`. Other requests don't need it.

**A refusal on purpose.** On the Linked platforms page in the Claude Console, the tester edits the cap down to $0 USD. After about a minute the change applies, and every request billed to the test customer is refused with `linked_organization_spend_limit_reached`. Priya notes that the organization's Monthly spend limit or a lack of credit that can pay produces the same error, which doesn't name the cause.

**Unlinking.** The tester then clicks the app, then **Unlink**, and confirms. Billed requests are typically refused within about 10 seconds with `user_profile_billing_not_authorized`, though a request using the ended connection's access token can get a `401 authentication_error` instead. Priya's app receives no webhook event and no email, so she plans how often to check whether customers are still linked.